A developer linking a vineyard's harvest database to Claude Enterprise searches for a separate installer image to produce certificates for her Docker Compose host, and finds only two images in the release.

The MCP tunnel stack's setup component runs from the proxy image. It can create a certificate authority (CA) and server certificate and add the CA with an Owner's setup token through the tunnel certificate API, which is in beta. The Compose file defines it this way, where `*hardening` refers to the file's shared security settings:

```yaml
  setup:
    <<: *hardening
    image: ${PROXY_IMAGE:?}
    entrypoint: ["/setup"]
    command:
      - init
      - --api-url=https://api.anthropic.com
      - --output=dir:/data
      - --transport=relay
      - --tunnel-id=${TUNNEL_ID:?}
      - --tunnel-domain=${TUNNEL_DOMAIN:?}
      - --skip-token
      - --register-ca
    volumes:
      - ./data:/data
    profiles: ["setup"]
```

The service belongs to the `setup` profile and mounts the whole `data` directory. `PROXY_IMAGE`, `TUNNEL_ID` and `TUNNEL_DOMAIN` come from `.env`.